The `oncall-setup` skill in Anthropic's oncall-kit has Claude propose a routing tree for `ONCALL.md` by crossing CODEOWNERS, or module ownership, with who actually responded to each failure class (a symptom-named cluster of incidents). Disagreements are flagged as questions for Phase 2, the Interview, and are not guessed. If one person handled most incidents across classes, Claude is to flag a bus-factor finding framed as team resilience, never as commentary on the person, and it is told not to route around the finding itself.